**Is there a default spending limit on a new Claude for Government org? I'd rather it not use up a billing account that other orgs share.**

If you set no cap, the only thing limiting the organization's spending is the balance of its billing account. In Claude for Government, several organizations can share one billing account, so an uncapped organization could draw on the balance the others rely on.

To limit how much the organization can spend from its account, a tenant administrator sets a spend cap on it on the Billing page. The cap is optional, and spend caps belong to each organization individually.